**Q: Before retiring an old custom Agent Skill, must I loop through its `skver_...` versions and clear each one first? I'm using the Claude API's Python SDK.**

A: No loop is needed. A single delete call on the Skill removes the Skill and every version that belongs to it:

```python
client = anthropic.Anthropic()

client.skills.delete(skill_id="skill_01AbCdEfGhIjKlMnOpQrStUv")
```

A custom Skill is a folder of instructions, scripts and resources that you uploaded, and each update to it is stored as a version with its own `skver_...` ID. The deletion covers all of them, including a version that an application has pinned in its Messages API requests, so check what still depends on the Skill first. Custom Skills are also shared across the workspace: any API key with access to that workspace can delete them.